**payroll-prep: no estimated employer taxes**

The payroll-prep skill in Anthropic's Small Business plugin tells Claude not to estimate employer taxes as a percentage of gross wages. Such a figure looks precise but can be off by hundreds, which is exactly the margin that matters when cash is tight and the owner is deciding whether payroll clears. When no payroll provider is connected, the skill has Claude produce output like this:

```
Employer taxes   not available — no payroll provider connected
Gross wages      USD 9,840.00
You will need gross plus your usual employer share in the account by the 20th.
```